A Claude Code session may be absent from Compliance API results because of how it was authenticated or routed. Sessions using a Claude Console Developer API key are not returned, and neither are those going through third-party cloud platforms like Microsoft Foundry, Amazon Bedrock, or Claude Models on Google Cloud (Google managed). For sessions on a user's machine, the user needs to be signed in with a Claude Enterprise account in an organization that has the Compliance API enabled. Those conditions govern local session capture.